A translation bureau staffs each project with a different crew and pays for a fixed number of Claude Enterprise (claude.ai) seats. Its developer wants the "close project" action to release a departing linguist's seat for the next hire.

The Admin API's `DELETE /v1/organizations/users/{user_id}` removes the member and returns any purchased seat they occupied to the organization's pool. It requires an Enterprise Admin API key with the `write:members` scope. In the Python SDK:

```python
import anthropic

client = anthropic.Anthropic()

removed_user = client.organization.users.remove("user_01AbCdEfGhIjKlMnOpQrSt")

print(f"id: {removed_user.id}")
```

The response confirms the removal:

```json
{
  "type": "user_deleted",
  "id": "user_01AbCdEfGhIjKlMnOpQrSt"
}
```

The action should skip anyone whose role is `owner`, `membership_admin` or `primary_owner`, since this endpoint can't remove administrators. If the identity provider manages membership (SCIM), removals return 400.